**Backup test passed. What about the leftover database?**

*My self-hosted Claude Managed Agents backup loaded cleanly into the `_restored` database. Do I keep it around?*

Delete it, because removing that second database is the final step of a backup test. On Kubernetes, a database administrator runs this statement, where `<database>` is the name from your connection string:

```sql
DROP DATABASE <database>_restored;
```

On Docker Compose, use this command and leave the two variables for the container to set:

```bash
docker compose exec -T postgres sh -c 'psql -U "$POSTGRES_USER" -d postgres -c "DROP DATABASE ${POSTGRES_DB}_restored"'
```

Until it's gone, start no server on it. One would rerun unfinished turns, call your inference provider and MCP servers, and possibly delete Files API files.